An operations manager at a food manufacturer needs extra bookkeeping help for year-end and is unsure whether to sign the person directly, go through an agency, or hire another firm. When counsel runs the worker-classification skill in Anthropic's employment-legal plugin before the work starts, the arrangement part of the intake draws out these details.

Claude asks how the company wants to structure the engagement: direct contractor, staffing agency temp, or vendor/SOW, which is a company-to-company deal. If a staffing agency is involved, Claude asks who pays the worker, the agency or the company, and who controls day-to-day work. Three more questions follow: whether there will be a written contract and a template in mind, roughly how long the engagement will run (weeks, months or over a year), and whether the worker will be alongside the company's employees doing similar work.